**Which verbs can stand in for "think" on Claude Opus 4.5?**

*Hi all! I'm porting a bunch of prompts to Claude Opus 4.5 and we leave thinking turned off. Lines like "think carefully about the schema" are all over the place. Worth editing, or am I being fussy?*

It's worth trying the edit. Claude Opus 4.5 is particularly sensitive to the word "think" and its variants when thinking is off, which is exactly your setup. Alternatives to try are "consider," "evaluate," and "reason through." Your schema line could become:

```text
Evaluate the schema carefully, then put your final answer in <answer> tags.
```

Search for the variants as well as the bare word. This advice is specific to Claude Opus 4.5 with thinking off; on current Claude models generally, a phrase such as "think thoroughly" often improves reasoning.